**I'm new to this and wiring up a call that lists memory versions through Amazon Bedrock. Which Anthropic-specific headers should my request carry?**

Anthropic's example request for List Memory Versions, a beta endpoint of the Claude API on Amazon Bedrock, sends two of them:

```bash
-H 'anthropic-version: 2026-10-21' \
-H 'anthropic-beta: managed-agents-2026-04-01'
```

The first header carries the version value `2026-10-21`. The second names the beta, `managed-agents-2026-04-01`. The two dates differ, so copy each one exactly. Both headers are marked optional for this endpoint, but the example includes both. Authentication is handled separately in the same request: it is signed with AWS Signature Version 4 and carries the AWS session token in `x-amz-security-token`.